**An empty diff after pushing to an empty remote**

Right after you connect a repository to a new, empty remote, Claude Code may find no changes to review. The setup looks like this, with `<branch>` being the one just pushed:

```bash
git remote add origin <url>
git push -u origin HEAD
git remote set-head origin <branch>
```

`origin/HEAD` now refers to that same branch, so there is no difference to show until the two diverge. With a non-empty remote, fetching after `git remote add` comes before creating the ref. The command that relies on this comparison is `/security-review`.